**During a traffic spike we failed a burst of Managed Agents webhook deliveries, with some successes mixed in. Are we close to a failure quota that gets us shut off?**

No failure count is involved. The reason `auto-disabled after sustained delivery failures` is set when deliveries to a Claude Managed Agents webhook endpoint fail continuously for a sustained period, so the trigger is duration. Any single `2xx` response resets that window, which means your mixed-in successes restarted it each time. For the same reason, one flaky event cannot disable an endpoint.

You may still have lost data: an event that failed its last attempt (three at most) was dropped silently. Two other triggers also ignore the window, since a `3xx` response or a URL resolving to a non-public IP disables the endpoint immediately.